After seeing a list of agreements awaiting signature, the founder of a two-person design studio picks one, a retainer contract from a new client, and wants the actual text read rather than just its subject line.

The contract-review skill in Anthropic's Small Business plugin gets from the list to the text in two moves. First, Claude calls the DocuSign MCP tool `getEnvelope` with the `envelopeId` of the chosen envelope, which returns the full envelope details. Second, it downloads the document for reading.

The names are easy to confuse. The plural tool, `getEnvelopes`, lists pending envelopes and includes an `envelopeId` for each. The singular tool, `getEnvelope`, takes one such `envelopeId` and fetches that envelope in full. In the founder's case, the identifier comes from the retainer contract's entry in the list.